Producing investment committee materials for private equity due diligence can be divided among four agents. Sector trends and comparable transactions come from a Market Analysis Agent using a FactSet MCP server. Valuation models come from a Financial Modeling Agent that reaches internal data warehouses through enterprise MCP servers. Potential issues are identified by a Risk Assessment Agent querying compliance databases and regulatory feeds, and a Synthesis Agent aggregates the specialists' insights into the materials. This workflow is the example that Anthropic's financial services guide gives for orchestrating specialized agents with Model Context Protocol (MCP), the open framework that connects agents to external tools, applications and data.